**The Custom badge in Claude Tag's connector list**

A **Custom** badge on an MCP server in Claude Tag's list of connectors means that the organization has already added that server on claude.ai, so an admin can select it directly. The list opens from **Organization settings > Claude Tag** (https://claude.ai/admin-settings/claude-tag): under **Claude's access**, select the **Claude's connectors** tab and click **Add**. After choosing the server, the admin signs in to it or enters fixed headers.